`group_member_addition_failed` is the Claude Compliance API activity type for a request to add members to a group that failed. It is returned by `GET /v1/compliance/activities` with a required `group_id` and an optional `member_ids` array, which holds the tagged IDs of the members that the request attempted to add. The failure can be partial. Some of the requested members may have been added before it occurred, so this activity does not show that the group's membership stayed the same.